**Looking up an event's input and result for a Claude Code mod**

A mod author who wants to know what data the `'tool.call'` event carries, what result it has, which methods a mods API namespace such as `$.ui` offers, or which elements a surface can draw can answer all of these with a text search for the name. Claude Code (use v2.1.287 or later for mods, which are plugins with event hooks) gathers these declarations in one generated TypeScript file. It sits under the mod's `.claude-plugin/types/` directory at the path `claude-code/index.d.ts`.